Claude Platform on AWS setup has four phases, which take an AWS account to a working Anthropic organization:

1. **Sign-up**, on the Claude Platform on AWS service page in the AWS Console.
2. **Anthropic organization setup**, at `platform.claude.com/partner-signup`.
3. **Workspace creation**, after which you note the workspace ID.
4. **Claude Console sign-in**, with access federated through AWS IAM.

The platform is the Claude API operated by Anthropic and billed through AWS Marketplace.